**When Claude needs an answer that only your application can produce**

A shipping quote may depend on a calculation that lives in a developer's codebase. To bring that calculation into a conversation, the developer lets Claude ask for it, has the application carry it out, and sends the outcome back. Claude itself does not run the function; the running and the returning both belong to the developer's code. Claude Platform calls functions offered this way custom tools.